**Q: What's the exact call that starts the code review session with memory in the Claude Cookbook memory notebook?**

A: It is a single call to `run_conversation_loop()`, the notebook's Python helper that calls Claude's API with the memory tool enabled, executes memory operations and returns the final response:

```python
response = run_conversation_loop(
    client=client,
    model=MODEL,
    messages=messages,
    memory_handler=memory,
    system="You are a code reviewer.",
    max_tokens=2048,
    max_turns=5,
    verbose=True,
)
```

Here `client` is an `Anthropic()` client from the Python SDK, and `MODEL` defaults to `claude-sonnet-4-6` (Claude Sonnet 4.6) unless `ANTHROPIC_MODEL` overrides it. The `messages` list holds one user message containing the question and the code to review, and `memory` is `MemoryToolHandler(base_path="./demo_memory")`. The system prompt is one short sentence, and the session runs with `max_tokens=2048` and `max_turns=5`.